**Large tool output offload in Claude Managed Agents**

The large tool output offload is the Claude Managed Agents mechanism that handles oversized tool results. It triggers when a tool returns more than 100,000 characters, which is roughly 25,000 tokens. At that point the output is automatically written to a file in the session's sandbox. The agent then gets two things in place of the full result: a truncated preview and the path to the file. To see everything the tool produced, the agent calls the built-in `read` tool on that path.